The Zoom plugin's Video SDK Android runbook, in Anthropic's `anthropics/knowledge-work-plugins` repository, sets out a four-step lifecycle order under the heading "Confirm Lifecycle Order":

1. Initialize the SDK client/context and register event listeners.
2. Generate or fetch the session token from the backend.
3. Join the session and establish media streams.
4. Handle participant, media and control events during the active session.

In this order, listener registration happens in the first step, ahead of both the token and the join.